# Troubleshooting the Claude Code Agent Proxy pod on Kubernetes

These entries apply to the self-hosted Agent Proxy for Claude Code runners, deployed in the `agent-proxy` namespace with a NetworkPolicy limiting its traffic.

### The pod never leaves `ContainerCreating`

It waits in that state until the Secret for the Agent Proxy key exists. Don't create the Secret yet if the pod's network is still unrestricted. Limit its access first, for example with a NetworkPolicy, and then store the key in a Secret called `agent-proxy-key` in `agent-proxy`.

### Probes or monitoring can't reach the health listener

An address of `127.0.0.1` inside the pod is out of their reach. Set `SELF_HOSTED_AGENT_PROXY_HEALTH_ADDR` to `:8081`.

### Sessions can't call a host in the same cluster

Each in-cluster host that sessions call needs its own `egress` item naming its pods and port. On a network plugin that matches cluster IPs, also allow the cluster IP of that host and of DNS.

### Nothing in the cluster monitors port 8081

When neither monitoring nor a load balancer reads that port, delete the policy's entire `ingress` item for it, along with its `ports` list.

### The node's address answers from the proxy's container

Test by running `curl --noproxy '*' --connect-timeout 5` against an HTTPS port that is open, such as `10250` on the node. A certificate error is a failed block, since it shows the connection arrived. Fix the policy and reapply it. Some network plugins still allow a pod to reach its own node, so look at the plugin's settings when the node responds.

### The policy has to be removed

Stop the proxy before you delete the policy. Start it again only after a corrected policy is applied.